# Worked example: dictating in Japanese with Claude Code's tap mode

Aiko is signed in to the Claude Code CLI with a Claude.ai account and wants to speak her prompts in Japanese.

**Setting the language.** She can pick it in `/config` or write it directly in settings, and both the language name and the BCP 47 code (`ja` for Japanese) are accepted. She uses the name:

```json
{
  "language": "japanese"
}
```

**First recording.** She runs `/voice tap` to enable tap mode. With nothing in the prompt input, she taps `Space`, sees `● REC · tap to send` in the footer, and describes a bug in a full sentence. A second tap of `Space` ends the recording. Claude Code submits tap-mode transcripts of three words or more, and it counts individual words in Japanese when it applies that threshold, so her sentence is inserted and sent.

**A stray tap.** Later she bumps `Space` on an empty prompt, mutters a single word, and taps again. One word is below the threshold. Claude Code inserts it without submitting, and she deletes it.

**Shell mode.** Finally she dictates five words while in Claude Code's shell mode. This time nothing is submitted despite the length: Claude Code inserts the transcript and waits for `Enter`. That wait applies in tap mode and also with the `autoSubmit` setting on (the `voice` option that sends a hold-mode transcript when the key is released). It requires Claude Code v2.1.333 or later.